**Q: The formulas in my comparable company sheet are done. What's left before Anthropic's comps-analysis skill would call it finished?**

Statistics, quality control and documentation remain. The comps-analysis skill in Anthropic's financial-services repository says to verify that statistics ranges are correct (its example is B7:B9, not B7:B10) and to check the quartile logic. Quality control means running sanity checks, verifying formula references, checking for `#DIV/0!` or `#REF!` errors, and comparing against known benchmarks. Documentation ends with date-stamping the analysis. The skill's practical tips add saving templates for reuse, using clearly dated version names such as "Comps_v1_2024-12-15", and having someone else check your formulas.